A translation dashboard for a publishing house marks a job as failed at the first error that it sees. Yet the same jobs later turn out to have completed.

On a self-hosted Claude Managed Agents server, a `session.error` event on the session's event stream needn't mean that the turn is lost: the server can retry a failed model call and still finish. The loop should show the message and go on reading. In Python, where `stream` comes from `client.beta.sessions.events.stream(session_id)`:

```python
for event in stream:
    match event.type:
        case "session.error":
            error_message = event.error.message if event.error else "unknown"
            print(f"\n[Error: {error_message}]")
        case "session.status_idle":
            if event.stop_reason.type != "requires_action":
                break
        case "session.status_terminated":
            break
```

The error branch has no `break`, and it falls back to `"unknown"` if `event.error` is missing. The two status events decide when reading ends.